The `config-guide` skill, part of Anthropic's claude-tag-troubleshoot plugin for Claude Code, gives a placement rule for plugins used by @Claude, the agent that responds when tagged in a connected chat surface. It recommends putting plugins on identity profiles rather than directly on agent scopes. Binding a profile at org scope makes its plugin available everywhere in one step. Attaching the same plugin to each agent scope instead means re-adding it for every new channel and keeping all of those attachments in sync by hand.